**Q: I want to label each transcript with the user's email. The Compliance API's local session messages response has a `session.user.email_address` field, but I keep getting null. Am I missing a parameter?**

No, you aren't missing anything. On GET `/v1/compliance/apps/sessions/local/{local_session_id}/messages`, `user.email_address` inside the `session` object is always null, because the messages endpoint does not resolve email addresses. The `session` object still describes the local session that the messages belong to: its `type` is `compliance_local_session`, and an example `id` begins with `clls_`, as in `clls_eyJ2IjoxLCJvIjoiOWEx…`. Don't build logic that expects an email address from this call, and make sure your parser accepts null in that field.